A help desk technician has set up a new laptop with Claude Desktop on third-party (3P). His lead asks whether this machine really sends what people type, and the inputs of Claude's tools, to the company's collector. He has been scrolling through stored logs hoping to spot something.

A test prompt checks content capture, the part of the OpenTelemetry export that `otlpContentCapture` controls. On the device, he sends `Run this command: echo laptop1-capture-check` in a new task or a new Code session and approves the command if Claude asks. About ten seconds after Claude replies, he searches the stored files on the collector's host:

```bash
grep -rohE '(prompt|tool_input)"[^}]*laptop1-capture-check' \
  /var/log/claude-otlp | sort -u
```

For each check, he replaces `laptop1` in both the prompt and the search with a new name of letters, digits, and hyphens, so that the search finds only that check's lines.